**The life of a thinking block in the Claude API**

When Claude thinks before answering, the response can carry that work in blocks of two kinds: thinking blocks and redacted thinking blocks. These blocks come with summaries and signatures. They can reach the application in a stream, and they can travel back to the API in a later request. Following one block through a conversation shows where it matters.

*Creation.* The tokens that Claude spends on thinking are billed as output, whether or not the response shows them. The response reports them like this:

```json
{
  "usage": {
    "input_tokens": 64,
    "output_tokens": 505,
    "output_tokens_details": {
      "thinking_tokens": 163
    }
  }
}
```

Of the 505 billed output tokens, 163 went to thinking.

*Return.* Thinking works together with tool use. A tool loop is the cycle in which Claude calls a tool and then continues with the result, and in that loop the application passes thinking blocks back to the API.

*Retention.* Sending a block back and having it stay in the context are separate matters. The Claude model determines which blocks from earlier turns remain. A block that remains is billed as input at the length of the full thinking, not the length of its summary. A block that the API strips or drops is not billed.

*Space.* Thinking counts against the context window, so a long conversation has to leave room for it.

*Removal.* Thinking block clearing takes blocks from earlier turns out of the context. Claude loses that reasoning, and the prompt cache misses from the first cleared block onward.